Sweeping effort means testing one Claude model at two or three levels of the effort parameter, which governs thinking, tool calling, and self-verification, on a sample of your own traffic. Do it before adding a second model, because the curve it produces is the baseline that any multimodel strategy has to beat. Give every level its own session. A change to top-level effort in the middle of a session invalidates the prompt cache and distorts the comparison between levels.